**Q: Account-level outbound calling in Zoom Phone. I put `phone:read:outbound_calling_rule:admin` as the read scope. Good?**

That string isn't the one listed. The granular OAuth scopes reference in the Zoom plugin for Claude (anthropics/knowledge-work-plugins) gives the account-level read scope as `phone:read:list_outbound_calling_rules`, used both to get countries and regions and to list exception rules. The full account-level set, shown with the `:admin` suffix, is:

```
phone:read:list_outbound_calling_rules:admin
phone:write:outbound_calling_rule:admin
phone:update:outbound_calling_rule:admin
phone:delete:outbound_calling_rule:admin
```

The write scope adds an exception rule. The update scope changes an exception rule or the countries or regions. The delete scope removes an exception rule. All four also come in a `:master` form, such as `phone:read:list_outbound_calling_rules:master`.